**Letting Claude react while you are away from the terminal**

When something happens outside your terminal and you want a running Claude Code session to respond, the event has to be pushed into that session. The MCP server that does the pushing is called a channel. Traffic can flow in both directions, with Claude reading the incoming event and answering back over the channel it arrived on. Channels are a research preview, and iMessage, Telegram, and Discord are included in it.